**I have a `capp_` ID and the Anthropic Python SDK. How do I dump both the writable and the read-only repos for that Bundle?**

Pass the ID to `retrieve`. One request to the Claude Tag API (beta, Claude Enterprise organizations only) returns both of the Claude Tag Bundle's GitHub repository lists:

```python
client = anthropic.Anthropic()

result = client.beta.organization.claude_tag.bundles.repositories.retrieve(
    "capp_011CZkZjLP1cWxj5EtMmdgbq"
)

for repository in result.repositories:
    print("write:", repository)

for repository in result.read_only_repositories:
    print("read-only:", repository)
```

`result.repositories` is the write access list, whose repositories Claude can write to as well as read. `result.read_only_repositories` is the list that the Bundle lets Claude only read. The call needs an Enterprise Admin API key in `ANTHROPIC_API_KEY` with the `read:claude_tag` scope.